Keeping revenue teams aligned without anyone documenting calls by hand is the purpose of a sales automation described in one of Anthropic's case studies. Sales calls are analyzed automatically against established methodologies, and the insights flow straight into customer relationship management systems like HubSpot and Salesforce. The product doing this is Otter. Richard Tasker of Otter described it as "a huge time saver" and also noted the value of a CRM that stays up to date on the deal.